A business development associate at a small biotech firm spends her days looking up which medicines are in development and which studies are testing them. She already works in Claude and wonders whether it can be given a specialist source for that kind of information.

The Claude marketplace on claude.com lists a connector called AdisInsight for this purpose. Its tagline is "Pharmaceutical drug & clinical trial intelligence," and it is powered by Springer Nature. A connector, in this setting, is an add-on that gives Claude access to an outside source of data along with tools for querying it.

To install it, she opens the AdisInsight listing at https://claude.com/marketplace/plugins/adisinsight-connector and follows the link labeled "Add to Claude," which opens in a new tab.